**Q: How much time does Hebbia say it saves on a pitch deck?**

By Hebbia's account from July 2026, when a managing director needed a deck to pitch a CEO before AI, a junior banker spent 2-3 days learning the company, pulling financials and building slides. In the pre-Opus days, the time to a first draft compressed by 12 to 24 hours. With earlier Claude Opus models on Hebbia, founding product manager Divya Mehta says, it took about a day end to end. Hebbia then codified the job into a Matrix, its analysis product, which gathers data across sources in deterministic agentic steps, does the analysis, and builds the final deck, financial model and internal research in a couple of minutes. Mehta says Claude Fable 5 tightens it further.